To read Anthropic's addendum on data processing, or to sign it, a person can turn to the "Privacy and legal" collection of the Claude Help Center. An article there explains how viewing and signing work. The document's full name is the Data Processing Addendum, and the article's title also gives its short form, DPA.